**Q: We have no spare engineering time this quarter. Did the stable computer use release switch off the beta our product depends on?**

No. When computer use came out of beta on the Claude API on August 19, 2026 as `computer_toolset_20260801`, the earlier beta versions of the tool remained available, so the release did not force anyone to upgrade. When you do schedule the move, budget real work for it. Upgrading an existing integration from `computer_20251124` changed two things: the shape of the request you send, and the way your application handles the tool. In return, the new toolset dropped the beta header, supported batch actions (several actions in one turn), enabled `zoom` by default, and offered per-member configuration through `configs`.